**I maintain a wrapper around the Anthropic client in TypeScript and want to type my config argument with the SDK's own options type. Since when has that been exported?**

The type you're after is `ClientOptions`, the client's options interface. The Anthropic TypeScript SDK exported it in version 0.5.7, released on 2023-07-19. If your wrapper has to work with very old installs, 0.5.7 is the release that introduced the export. Keep it distinct from the similarly named `RequestOptions` type, which was exported separately and later, in version 0.6.1 on 2023-08-23. A wrapper that refers to both names relies on both of those releases, so 0.6.1 is the first version that had the pair.